**Q: Checking my understanding of the release ledger in the Zoom plugin's SDK upgrade guide: the version we already run is left out, and the target version is counted. Right?**

Yes. In the SDK Upgrade Workflow of the partner-built Zoom plugin (anthropics/knowledge-work-plugins), the release ledger collects every release from `current_version` (exclusive) up to `target_version` (inclusive). If the target is `latest`, collection runs through to the latest release. For a customer on `6.3.1`, the ledger begins with the release after `6.3.1`.

Each entry records five things: the version, the release date, the release URL, breaking/deprecated notes, and required migration actions. The upgrade steps are sorted in ascending version order, so the oldest release comes first.